Advisor tool status on Claude Platform has three parts: it is in beta, it works on select models, and it is eligible for zero data retention. The tool lets an executor model get strategic guidance from an advisor model during generation. Its eligibility has one exception, for Covered Models such as Claude Opus 5.6. These need 30-day data retention, also in the advisor role, unless the organization qualifies to use them with zero data retention.